A focused session of N questions that also updates the student's plan is available in Anthropic's Claude for Legal law-student plugin as `/law-student:session`. Long-range planning, whether creating a long-term study plan or revising it, goes through `/law-student:study-plan`. Although the two commands have different names and do different jobs, a single skill backs both of them, and it is called study-plan.